**My entry file never imports `httpx` above the alias line, yet `httpx2.alias_httpx()` still fails with `RuntimeError`. This is an app on `anthropic` Python SDK 1.x. What am I missing?**

The condition covers the whole process, not just your file. `httpx2.alias_httpx()`, which makes `import httpx` and `import httpcore` resolve to `httpx2` and `httpcore2`, raises `RuntimeError` when anything imported `httpx` or `httpcore` before it ran. A module imported above the call may have pulled in either one. Make the alias the very first thing the application's entry point does, with every other import below it:

```python
import httpx2

httpx2.alias_httpx()

from anthropic import Anthropic
```

A duplicate call elsewhere in the application is not the culprit. Calling `httpx2.alias_httpx()` twice is harmless, because the second call is a no-op.